The per-turn `stop_reason` check in the Claude TypeScript SDK's streaming beta tool runner guards against truncated tool calls. Schema validation alone cannot do this, since an input that was cut off mid-stream may still satisfy the schema. In addition, `@anthropic-ai/sdk` releases before 0.121.0 run the tools of such a turn anyway. The guard matters for turns with a tool call. When a text-only answer is truncated, the runner simply returns it.

```typescript
const message = await messageStream.finalMessage();
const hasToolUse = message.content.some((b) => b.type === "tool_use");
if (hasToolUse && message.stop_reason !== "tool_use" && message.stop_reason !== "pause_turn") {
  throw new Error(`tool input cut off by ${message.stop_reason}`);
}
```